**Work focus of legacy Claude memory**

Memory in the legacy Claude memory experience is designed to focus on work-related topics, which makes Claude a more effective collaborator. One consequence appears when a person imports memories from another AI provider: Claude may not retain personal details that are unrelated to work. An account has the legacy experience if it shows Memory in Settings > Capabilities, or a Generate memory from chat history setting in the updated Settings layout. Imports run on the web and Claude Desktop, are experimental, and aren't currently available to Enterprise organizations on legacy memory.